After a model upgrade, prompts still fit in 1M tokens of context and max output is still 128K tokens, yet Claude API requests that never set the effort parameter now run at `medium` where they used to run at `high`. Adaptive thinking, in which the model decides how much to think and effort steers it, has also gone from "Adaptive" to "Adaptive (always on)". These are the two thinking-related differences of swapping Claude Opus 4.8 for Claude Opus 5.6.